Amara, a mobile developer, has finished a bug fix and wants it in front of her teammates for review before lunch. Normally that means committing, pushing a branch and filling in a pull request, each as a separate step.

The Commit Commands plugin, listed in the Claude marketplace on claude.com, folds those steps together:

```
/commit-push-pr
```

This runs the complete workflow at once: it commits her changes, pushes them to a feature branch, and creates a pull request, which is the request for others to review and merge the work. One condition applies to the last step. Creating the pull request requires the GitHub CLI, the `gh` command-line tool, to be authenticated. Amara checks that she has signed in with `gh` before running the command.